The `root-cause-capa` skill in Anthropic's Claude for Manufacturing plugin drafts most, but not all, of an 8D, the eight-step problem-solving report whose steps are numbered D1 to D8. It writes D1 through D5 and also D7. D6 and D8 are left empty on purpose, because those two steps need something to have actually happened. Requests such as "write the 8D" invoke the skill.